**Reviewing a teammate's pull request that turns on threshold compaction in our Claude Messages API calls. What has to travel with the request besides the body change?**

Look for the beta header `compact-2026-01-12`. Threshold compaction, which has the API summarize older context automatically when input tokens reach a trigger (150,000 by default), is in beta, and a Messages API request that uses it must carry that header. Two similar strings are involved, so check both: `compact-2026-01-12`, with hyphens, is the beta header, while `compact_20260112`, with an underscore, is the edit that belongs in `context_management.edits`. The Messages API is the only API listed for the `compact-2026-01-12` header.